**beginner q: I must shrink long chats client-side on Claude Mythos 5.1. do I need to carry the old thinking blocks along so the API doesn't complain?**

The opposite: leave them all behind. The recommended client-side shape is called simple compaction. When the conversation grows too long, summarize it into one message, then begin the next request with that summary and the user's new turn. Send nothing older, neither earlier turns nor earlier thinking.

Here is why it passes. Claude Mythos 5.1 has preserved thinking, so the Claude API checks every `thinking` block you replay against the conversation that produced it. Your summary is a plain user message, and with no old thinking in the request, nothing remains that could fail the check.